Sam's tutorial says to open the terminal next to the chat, but his window doesn't match the screenshots.

In the Code tab of Claude Desktop (v1.2581.0 or later), the steps depend on which buttons a session shows. Hovering over the icons at the top reveals their names. If Sam sees **Show side panel** or **Hide side panel**, he shows the panel and picks a pane from its list or **+** menu. If he sees **Terminal**, **Changes** (the diff view), **Browser**, or **Files**, he clicks that button. A missing button means looking under **View options** or **More > View options** in the **⋯** menu after the session title.

**Background tasks** and **Plan** open from the side panel or those View options menus once the session has something to show in them.